# Decision guide: change project tags in claude.ai or through the Admin API?

Project tags are tag key and value pairs on Claude projects. They can be managed by people in claude.ai or by code that calls the Admin API's project tag endpoints, which are in beta (header `ce-project-tags-2026-10-09`). The two routes have different powers.

**You need to tag projects that you can't edit.** Use an Admin API key with the project tag scopes. It reads and sets tags across its whole organization, private projects included, apart from projects that return a `404` error. In claude.ai, setting a project's tags is limited to people who can edit that project.

**You need to clear the value of a required tag key.** A required key is one that the organization demands on newly created projects. People in claude.ai may change its value but not remove it, while the Admin API key can remove it. The API doesn't indicate which keys are required, so ask an owner before scripting removals.

**You need a new tag key or a new project.** The Admin API can create neither, so this work stays in claude.ai.

**You need to change how a key behaves.** An organization owner does this on the tags page, `https://claude.ai/admin-settings/tags`. The tasks that live there are:

- archiving or restoring a tag key, or a value on its list
- choosing **Predefined values only** or **Any value**
- requiring a key on newly created projects
- allowing a key on chats and sessions, or requiring it on new ones

**You want a script that writes tags without seeing them.** Granting only `write:project_tags` won't achieve that. Every request that sets or removes tags responds with all of the project's tags.